# Troubleshooting SSH Sessions in Claude Desktop Code (v4.29.0 and v4.4212.0)

**A cloud provider's key or base URL is missing in an SSH or WSL session.**
Claude Desktop v4.29.0 (2026-10-27) changed which `CLAUDE_*`, `ANTHROPIC_*` and `DISABLE_*` variables these sessions take from your computer's environment. Most settings, on/off values and numbers still go to the session. Most other text, which includes a cloud provider's key or base URL, goes only if it is saved under Environment variables. Save the value there.

**A connection over a slow route fails before it comes up.**
Check your version. On Mac and Linux, v4.4212.0 (2026-10-29) gave connections through a proxy command or jump host a longer second try, so that a slow route has time to come up. The longer try applies only where your SSH config sets no ConnectTimeout.

**The jump host's sign-in dialog closes while you are still signing in.**
Version v4.4212.0 stopped the sign-in dialog for a jump host (ProxyJump) from closing after 30 seconds. Update if you run an older version.

**A `%LOCALAPPDATA%\` path in `sshClientPath` is not accepted on Windows.**
This concerns third-party (3P) deployments, where `sshClientPath` is a beta setting. Version v4.4212.0 began accepting a path that starts with `%LOCALAPPDATA%\` under three conditions:

1. Machine-wide policy (HKLM) sets the path.
2. The transport is `sshTransport: system-openssh`.
3. Claude does not run as administrator.

Confirm all three. Weigh the risk as well: whoever replaces a program in that location can see SSH passwords and get around `sshHostAllowlist`.